A Slack user who @-mentions Claude and receives a notice that Claude is disabled in the channel, with no reply to the question, may be writing in a channel that hasn't been approved. Invitations of `@Claude` remain open to every workspace member, but Claude keeps quiet outside approved channels. This is how Claude Tag behaves once an organization on the Enterprise plan limits it to approved channels.